"commitment impact not traceable: no work order to sales order link in the ERP" is the wording that the morning-plant-pulse skill in Claude for Manufacturing instructs Claude to use, once and with the count, when `so_link` is false. Otherwise a null `commitment_impact` is for Claude to trace through `sales_order`. This applies to late jobs, machines down, quality holds and one-sided contradicted items, which `pulse_model.json` keeps under `exceptions`. Its neighbour `data_problems` supplies the numbered table through `numbered` and `count`, and keeps `checked_nothing_wrong` apart, with no numbers and no place in the count.